A backend developer keeps seeing troubleshooting requests reach a helper agent with no way to tell which device they concern. He wants the missing identifier caught before any model spends effort on it.

The v1 change in the support-desk example of anthropics/single-agent-loop-kit handles this in `app/orchestrator.py`. It adds a tool for the router, the agent that directs each request, named `diagnose_device`, with two required parameters: `serial` and `question`. When a call arrives without a serial number, the code refuses it, so the check does not depend on the model behaving well. The same change took `diagnostics` out of the `delegate` enum, the list of specialists the router can hand work to, so the router reaches diagnostics through the tool instead.